Token counts for a model inference call in the Claude Managed Agents beta are found in the `model_usage` field (`ModelUsage` in C# and Go, `modelUsage` in Java and PHP). The event holding that field is `span.model_request_end`, emitted once the call completes. Its counterpart for the beginning of the call is `span.model_request_start`. Both belong to the span events, the group of markers placed around activity for observability, with timing and usage tracking as their purpose.